Lena has just joined a startup as its first tester, and the team has no organized record of what gets tested. She wants to know whether her AI assistant can help her set up and browse that structure.

The BrowserStack plugin for Claude includes a set of test-management tools. For creating and recording, it has `createProjectOrFolder`, `createTestCase`, `createTestRun`, `addTestResult`, and `createLCASteps`. For retrieving plans, it has `getTestPlan` and `getSubTestPlan`. For browsing, it has `listFolders`, `listSubTestPlans`, `listTestCaseTemplates`, `listTestCases`, and `listTestIds`. These back the listing's promise that users can manage test cases and create test cases and runs from plain English prompts, so Lena can describe in words the folder or test case she wants rather than building it by hand.